Hand edits to a deployed Enterprise Frontier Safeguards (EFS) bucket are off limits for its configuration, its policy, the KMS key's policy, the IAM roles and their policies. Lifecycle rules are checked too: dropping a required one or adding one that expires objects causes a failure in "Test setup" or in a check that runs later. There is a single exception, applied by running the CloudFormation deploy command again with `--parameter-overrides`, where parameters you leave out stay at their previous values whatever the file says. That exception is setting `ReviewExpiryDays`.